# By reference and by value: two ways to name a tool in a Claude system message

The Claude Messages API lets a `role: "system"` message, appended partway through `messages`, change which tools the model can use. The blocks that do this go in that message's `content` array, and they identify a tool in one of two ways.

| | By reference | By value |
| --- | --- | --- |
| `tool` object | `{"type": "tool_reference", "name": "..."}` | `{"type": "tool_definition", "definition": {...}}` |
| Where the full definition lives | Sent earlier, such as in `tools` | Inside the block |
| Allowed in `tool_addition` | Yes | Yes |
| Allowed in `tool_removal` | Yes | No |

Both forms are in beta. The single header `inline-tools-2026-09-15` turns on both, so a request that sends it has no need for `mid-conversation-tool-changes-2026-07-01`. It is accepted on the Claude API, Claude Platform on AWS, Claude Models on Google Cloud (Anthropic managed) and Microsoft Foundry.

For a custom tool, `definition` carries the same `name`, `description` and `input_schema` that a `tools` entry would. Anthropic-defined client and server tools work by value as well. The computer use and browser use tools are excluded during the beta: a message that defines either gets a 400 error, so those two are declared in `tools` and added by reference.

References suit any tool that the application can describe at the first request. Such a tool goes in `tools`, marked `defer_loading: true` if the model shouldn't see it yet, and a `tool_addition` reference surfaces it when needed. Values are reserved for a tool that nobody could describe at the first request, or one whose definition later changes.

Withdrawal is reversible. After a `tool_removal`, which always takes a reference, the same tool can be re-offered or defined again further on.